**Removing participant backgrounds from raw Zoom video**

Placing meeting participants inside a custom virtual environment is easier with their backgrounds removed, and Zoom's Windows Meeting SDK can provide a mask for that purpose during raw data capture. Only a meeting host who has a raw streaming token is able to switch it on. The partner-built Zoom plugin in anthropics/knowledge-work-plugins documents this background-removal feature in its raw video capture guide under the name alpha channel mode.